**Q: Export formats for Claude Design? Need to archive finished work and pass some of it along.**

Claude Design exports to four formats:

- HTML bundles
- PPTX
- PDF
- Google Slides

Those exports cover taking generated designs out of Claude Design for archiving or sharing. Two more routes exist for passing work along. You can hand a design off to Claude Code, which suits work headed to engineering, and you can send designs to the partner tools that Claude Design supports. For example, you might save a PDF of a finished landing page for your archive and hand the same design to Claude Code.